An admin screen at a translation bureau fills a dropdown with the allowed choices for each label that goes on a Claude project. The dropdown for "language pair" loads fine. The one for "job reference" fails with status `400`, and so does the screen's "add new choice" button.

Both calls go to the Admin API for project tags (beta, header `ce-project-tags-2026-10-09`), and both failures carry `tag_key_not_list` in `error.details.error_code`. The code means that this tag key takes any value, so its values can't be listed and nothing can be added to them.

No registration step is needed for such a key. The developer sets the value on the project directly, without adding it first. On the screen, a text box suits "job reference" better than a dropdown. The text entered still has to follow the rules for values, or the API returns `invalid_tag_value`.